**Q: Could someone map out the content classes in the Claude C# SDK v13? I also hit a null on `BetaMessageParam.Content` that I never saw on v12.**

Two classes were renamed in v13 of `Anthropic` (API version `2026-10-21`), and system messages gained two of their own:

- `MessageParamContent` is now `MessageContentParam`.
- `BetaMessageParamContent` is now `BetaMessageContentParam`.
- `SystemMessageParamContent` holds a string or a list of `TextBlockParam`.
- `BetaSystemMessageParamContent` holds a string or a list of `SystemMessageContentBlock`.

A `List<ContentBlockParam>` or `List<BetaContentBlockParam>` no longer converts to system content.

The null is expected. `BetaMessageParam` is now a union of per-role classes, and `Content` is optional on `BetaSystemMessageParam`, so the union's `Content` can be `null`. Check for that before reading it.